**Restarting the OpenShell gateway**

The NVIDIA OpenShell gateway cannot be restarted without interrupting everything in the openshell-policy reference (anthropics/claude-quickstarts). At shutdown OpenShell's Docker driver stops all sandboxes, and every worker's connection passes through the gateway. The log buffer is lost too. The audit collector records that loss as a gap for each sandbox it was following, and shrink, which removes unused network rules, refuses any window containing a gap. For an upgrade, the operator stops the poller, waits for workers to go idle and restarts, then runs these before starting the poller again:

```sh
make test
make check
make enforce-check
```